An architecture firm has an agent that checks building plans using packaged instructions for reading floor layouts. After the team moved its tool execution to an in-house server with `/srv/plans` as the working directory, the developer needs to know where those instruction files end up and how the agent will find them.

In Claude Managed Agents (beta), the packages are skills, and a self-hosted worker, the process that runs the agent's tools on your machine, downloads each one to `<workdir>/skills/<name>/`. Here a skill named `floor-layouts` sits in `/srv/plans/skills/floor-layouts/`.

Anthropic's cloud sandboxes keep skills in `/workspace`. When the working directory is anything else, the agent's system prompt needs an update so Claude can locate the skill files. The developer adds a line such as: "Your skills are in `/srv/plans/skills/`, one directory per skill."